An IT administrator is asked to approve a new Claude add-on for colleagues who use the Epiq Access platform. Her one question is whether people who connect through Claude are held to the rules that already govern them on the platform. The listing for the Epiq Access plugin on the Claude marketplace answers this directly. It says that the plugin ensures data security and governance "with the same Epiq Access permissions and controls." Permissions are the settings that determine what each user may reach, and by the listing's account those existing settings carry over when someone asks a question through the plugin. The listing's headline makes a matching claim, calling the plugin "Secure, identity-aware access to the Epiq Access platform." Both statements are the listing's own claims, and she records them that way in her review.